**Two kinds of limits in Claude**

People who work with Claude can run into two separate kinds of limits, and the two work in distinct ways. One concerns time, and the other concerns the size of a single chat.

A *usage limit* controls how much you can interact with Claude over a specific period. A useful picture is a "conversation budget." The budget determines how many messages you can send to Claude, or how long you can work with Claude Code, before you have to wait for the limit to reset. On paid plans this budget has two parts. The session limit resets every five hours, and the weekly limits reset once every week. Verified Ultra accounts are an exception, since they have no five-hour limit.

A *length limit* relates to the context window, which is the amount of information Claude can work with in one chat. The context window acts as Claude's working memory, and it sets how much content Claude can process and remember at once.

The distinction can be stated as two questions:

| Question | Limit involved | What it is tied to |
|---|---|---|
| How much can I do with Claude before I must wait? | Usage limit | A time period (five hours or a week on paid plans) |
| How much material can Claude hold in this chat? | Length limit | The context window |

A Pro subscriber who has sent many messages through the morning and must now wait for a reset has met a usage limit. Someone whose one conversation has grown to the edge of what Claude can hold at once is dealing with a length limit.